A paralegal supporting a small in-house team is puzzled: months ago a lawyer bypassed the conflicts check on an urgent matter, and the warning still shows up in every summary.

That persistence is intended. The `/portfolio-status` skill, in the litigation-legal plugin of Anthropic's claude-for-legal repository, has two separate conflicts rules:

```
Conflicts unresolved:      conflicts.status in [pending, not-run] and status != closed
Conflicts override active: conflicts.override.by != null
```

The first catches non-closed matters where the conflicts check is still pending or was never run. The second catches matters where the check was bypassed, shown by a populated `conflicts.override.by` field in the matter log `_log.yaml`. The rollup lists these as "Conflicts bypassed (override active)".

The override flag never auto-clears. The skill calls it a "permanent flag until manually cleared," so it will keep appearing on her reports until someone clears it by hand.